Wen extracts invoice fields with Claude from a C# accounting plug-in. The prompt pleads for "JSON only", and a cleanup routine trims stray text before parsing. An old snippet from a coworker sets the response shape in `output_format`, and Wen is unsure whether to copy it.

Structured Outputs is the feature for getting a response in a defined format. Version 12.3.0 of the Anthropic C# SDK, released on 2026-01-29, added support for Structured Outputs in the Messages API. That release also migrated where the message format is sent: it goes in `output_config` rather than `output_format`. The coworker's snippet reflects the older placement. Wen upgrades to 12.3.0 or later and sends the format in `output_config`. Before this release, version 12.0.0 (2025-12-10) had added support for the structured outputs beta.